**Comparison: where a Python-to-TypeScript port must match exactly and where it may differ**

After comparing a rulebook-driven translation (A) of toml 0.10.2's `encoder.py` with a scratch baseline (B), the run1-toml difference report in Anthropic's code-migration-kit-with-claude-code repository proposed amendments to the kit's rulebook. Four of them sort Python/JavaScript differences into those the port must eliminate and those it may accept. "Parity" here means behavioral agreement with the Python original, which a harness checks.

| Amendment | Must match Python | Accepted divergence |
|---|---|---|
| 3, float formatting | Non-finite values render as `nan`, `inf`, `-inf` | Exponent forms such as `1e-05` vs `0.00001`, enumerated as accepted-with-marker |
| 4, int/float dispatch | Use `Number.isInteger`, not `isSafeInteger` | Integral floats render without `.0`, normalized by the parity harness |
| 7, None→null | Null entries inside inline tables are emitted, never skipped | `"null"` where Python prints `"None"`, parity-normalized |
| 8, exceptions | Encoder-side `ValueError`/`TypeError` become `Error`/`TypeError` with byte-identical messages | None listed |

Amendment 3 starts from the fact that Python's `str(float)` and JavaScript's `String(number)` do not agree. The report treated the non-finite mapping as closed-form, matching both Python and TOML exactly, and so permitted no TODO for it. A had produced `"Infinity"` and deferred the problem with `TODO(port)`.

Amendment 4 declares the `.0` loss up front so that each translator does not rediscover it. Amendment 7 covers `null` reaching `dump_value` or `dump_inline_table`, where the text may differ but the entry must survive; B had dropped such entries. Amendment 8 rests on the report's position that error messages are part of the parity surface, and it noted that A had improvised the exception mapping twice.